Drafting is Step 5 for each document section in the doc-coauthoring skill from Anthropic's anthropics/skills repository. Claude uses `str_replace` to replace that section's placeholder text with the drafted content. If the document is an artifact, Claude then provides a link to it. If it is a file, Claude confirms completion and names the file. In both cases it asks the user to read through the draft and indicate what to change, noting that being specific helps learning for the next sections.